Only exit code 0 counts as a clean result when the anthropics/claude-quickstarts NVIDIA OpenShell demo checks a sandbox's policy for drift, and its README says to regard every other code as drift. Code 0 comes with `result: within_boundary`. Code 1 names a request that the sandbox's policy allows and the boundary policy does not, and code 3 signals an undecided check. With an extra rule for example.com in place, the following output, with exit code 1, came from `openshell-prover check`:

```
result: exceeds_boundary
coverage: domains=filesystem,network_l4,network_rest,process,landlock
counterexample: network binary=- ancestor_binary=- binary_identity_required=false host=example.com:443 destination_ip=8.8.8.8 trusted_gateway=false protocol=rest method=GET path=/
```